Kofi cloned an unfamiliar open-source project and wants Claude Code to run its build and test scripts. His shell holds a deploy token in an environment variable, and his home directory contains credential files. His workaround so far has been to unset variables by hand before each session, and he sometimes forgets.

The `sandbox.credentials` setting fits this job. Claude Code 2.1.187 (June 23, 2026) added it to block sandboxed commands from reading credential files and secret environment variables, which covers both places where Kofi keeps secrets.

The setting concerns sandboxed commands, meaning commands that run inside Claude Code's sandbox, so the project's scripts need to run sandboxed for it to matter. Kofi confirms with `claude --version` that he has 2.1.187 or later and then configures `sandbox.credentials`.